When a cinema's showtimes page refuses to cooperate, a movie-night planner replies to Claude with its normal success template: the word "failed" plus the current list of tabs. Nothing in that reply marks the call as a failure.

The browser use tool (`browser_toolset_20260801`) on the Claude API expects a failed call to come back as an ordinary error result. It sets `is_error: true`, explains the problem in text, echoes `"toolset_name": "browser"`, and omits the `browser_state` block that normally reports tabs:

```json
{
  "type": "tool_result",
  "tool_use_id": "toolu_01LeUTyqkhRxBFq1QTG3pkwN",
  "toolset_name": "browser",
  "is_error": true,
  "content": "Error: Navigation refused. Only http and https URLs are allowed."
}
```

Flipping the flag while keeping the tab list is not enough, because `browser_state` on an error result causes an `invalid_request_error`. A tab that opened during the failed call is listed in `tabs` on the next successful result.